A note that the window may not draw themes yet appears after a theme is applied or previewed, or after `/fireworks` is typed, when no window has reported that it draws a mod's backdrop. The note comes from Anthropic's Theme examples plugin, which requires a Claude Desktop version that draws such a backdrop behind the chat. The plugin's commands all keep answering in that case, and a theme applied to the project still gets saved.